**Q: Listing comments on a Drive file should return some default fields if I leave out `fields`, like other calls do, shouldn't it?**

Comments are an exception. The Google Drive API v3 reference in the google-drive-api skill of Anthropic's claude-tag-plugins repository states that comment endpoints require an explicit `fields=` param, the parameter that selects which response fields come back, because there is no default. When you list with `GET /files/{fileId}/comments`, the value must include comment subfields:

```
GET https://www.googleapis.com/drive/v3/files/{fileId}/comments?fields=comments(id,content,author,resolved,replies)
```

Besides `fields`, the list call accepts `pageSize`, `pageToken`, `includeDeleted` and `startModifiedTime`.